The owner of a twelve-person fabrication shop does his own buying between jobs. He reads the chat reply and rarely opens attachments, and he wants to check that each supplier's quote was captured correctly.

The supplier-quote-request skill in the Claude for Manufacturing plugin is written for that habit. It tells Claude to show every ingested bid record in the reply itself, using the summary table from `shared/replies.md`. The table gives the supplier, the source file, the prices at each quantity break as quoted, and `fields_missing`, the list of required fields the supplier left out, under that exact name. Claude also saves the full record.

The skill explains why both steps are needed: the buyer reads the reply. A record that exists only in a file nobody opened has not been shown, and a raw YAML block "is shown but not read."